Two tokens with separate lifetimes are involved when an Azure workload federates with the Claude API: the Microsoft Entra token that it presents, and the Anthropic access token that `POST /v1/oauth/token` gives back. The second is short-lived and is renewed automatically by the Anthropic SDK. Its duration is configured on the federation rule, the record that matches the Entra token's claims. The field applies only to the Anthropic access token and is named `token_lifetime_seconds`.